**Q: Default OEE cutoffs for the floor map colours in Claude for Manufacturing?**

The floor schematic in the `daily-production-report` skill colours machines by OEE (overall equipment effectiveness) in three bands:

| State | Default |
|---|---|
| Good | OEE at or above 75% |
| Watch | OEE from 60% up to the good line |
| Poor | OEE below 60% |

Under these defaults, a running machine at exactly 75% is Good, one at 60% is Watch, and one at 59% is Poor. All three states are configurable. The plant sets the thresholds, and the skill supplies these defaults only until the plant has set its own.